A front-end developer wants Claude Code to work with a page in his browser, but the browser add-on and Claude Code won't link up. A colleague has a similar problem with the desktop app, where a switch in the settings stays inactive.

Both are connection problems with the Claude in Chrome extension, which is available on paid plans (Pro, Max, Ultra, Team, and Enterprise). Whether the other side is Claude Code or Claude Desktop, the place to start is restarting or updating the Chrome extension.

After that, the fix depends on the product. The developer should restart or update Claude Code if the extension still won't connect to it. The colleague, whose Claude in Chrome toggle isn't active in the desktop app's Connector settings, should restart or update Claude Desktop.